**The `spinnerVerbs` setting**

`spinnerVerbs` is a Claude Code setting for customizing spinner verbs, the verbs that go with the Claude Code spinner. It was added in Claude Code 2.1.23, which was released on January 29, 2026. To check whether an installation is at that version or later, run `claude --version`.